**Keeping newly added desktop tools from running unapproved**

Add a tool to your desktop driver next month, and an approval check that names only the risky tools will pass it silently, because it isn't on the list. In the Claude SDK computer toolset (beta, Python and TypeScript), an allowlist avoids this. Let `wait`, `cursor_position`, `zoom` and `screenshot` through, since they have no effect on the desktop, and send every other tool to a person. The result is a fail-closed `confirm`, shown in TypeScript with your own `askUser`.

```typescript
import type { BetaComputerConfirmContext } from "@anthropic-ai/sdk/helpers/beta/toolsets";

const NO_EFFECT = new Set(["screenshot", "zoom", "cursor_position", "wait"]);

async function confirm(ctx: BetaComputerConfirmContext): Promise<boolean> {
  if (NO_EFFECT.has(ctx.member)) {
    return true;
  }
  return askUser(`Allow the "${ctx.member}" tool?`);
}
```